"Which tool should I install packages and start the app with?" a freelance developer asked while setting up the Email Agent demo from Anthropic's claude-agent-sdk-demos GitHub repository. The demo's README lists the Bun runtime (or Node.js 18+) as a prerequisite and shows npm commands as alternatives, so he was unsure which one the project expects Claude to use.

The project's `CLAUDE.md` file, which holds instructions for Claude, settles it in one line:

```
- always use bun in this project
```

Claude is told to use Bun in this project at all times. To match that, he ran the Bun forms of the README's commands instead of `npm install` and `npm run dev`:

```bash
bun install
bun run dev
```

He then opened `http://localhost:3000`. Anthropic says the demo is for local development only and should not be deployed to production or used at scale.